Getting Claude Code connected to Asana is a one-time job. The manual route begins with making an Asana OAuth app, continues with registering Asana's V2 MCP server in Claude Code, and ends with authenticating and checking that the link works. The Asana plugin README in anthropics/claude-plugins-official names a quicker way: type `/asana-setup` inside Claude Code and follow the steps it prints.